After a week away, a network technician comes back to a complaint about an outage at a branch office. Somewhere in RT (Request Tracker) there is a ticket about it, and he needs to find it and read what was done in his absence.

The RT (Request Tracker) MCP server, listed as a plugin in the Claude marketplace, connects Claude to a live RT instance via the REST2 API. Its tools for searching and reading tickets include these five:

```
search_tickets
get_ticket
get_ticket_history
get_transaction
get_ticketsql_grammar
```

They line up with two things the plugin supports: searching tickets with TicketSQL, the query syntax it uses for searches, and reading ticket details and history. For the technician, `search_tickets` fits finding the outage ticket, while `get_ticket` and `get_ticket_history` fit reading its details and its past.